Noise floor calculation for an eval of a Claude API application uses the baseline run with the rep count it really had. On the target metric, take the paired-difference 95% confidence interval at the current n × R, where n is the number of cases and R is the number of reps (repeated runs per case). Half the width of that interval is the noise floor. When the metric is a pass-rate, `1/sqrt(n·R)` gives a rough value.